A developer on a recipe app decided to configure alert emails gradually. She added only the mail relay's address to her agent server, planning to pick the sender and audience after lunch. Following the restart, the server stayed down.

Self-hosted Claude Managed Agents does not accept a partial email setup. Three settings are required, and none has a default: `mail.host` (the SMTP server), `mail.from` (the sender) and `mail.recipients` (who gets the alerts). Once any `mail` setting other than the password is present, the server won't start unless all three are there.

Her fix is to complete the block in the settings file:

```yaml
mail:
  host: smtp.example.com
  from: cma-server@example.com
  recipients:
    - alerts@example.com
```

On Docker Compose she then runs `docker compose up -d --force-recreate cma-server` and checks that `docker compose ps cma-server` shows `healthy`.